**Q: The Usage chart in Claude Desktop shows estimated cost, but some days are blank even though I know I was working. Is that a bug?**

It's intended. Claude Desktop v1.40609.0 (2026-08-27) added an estimated-cost view to the Usage page chart for third-party (3P) deployments. In that view, days containing turns that have no estimate show as gaps rather than $0, so a blank day doesn't mean the day was free. The view is available when the organization has turned on cost estimates. The chart can then switch between tokens and estimated cost, plotted per day, or per week when the range is 90 days.